File operations are one group of tools in Claude Code, the coding assistant from Anthropic that runs in the command line. They cover three actions on the files in the user's project: searching them, reading them and editing them. File operations sit alongside Claude Code's other capabilities, which are terminal access, web access and MCP server support.